Data Completeness and Data Accuracy are two of the four categories in the Mapping Verification Checklist of the pitch-deck skill, in Anthropic's anthropics/financial-services repository. Completeness requires that every template placeholder has mapped data, that all citations are recorded for footnotes, and that no placeholder in [brackets] remains unmapped. Accuracy requires that figures match the original documents exactly, that years and time periods are correctly noted, that company names are spelled correctly, and that calculated values (consensus, projections, multiples) are verified.